# Worked example: following one text block across a pause

This example traces a streamed turn under Resumable Messages, a Claude API beta (header `resumption-2026-10-08`). The response hits `max_tokens` in the middle of a word, and its stream closes like this:

```sse
event: content_block_delta
data: {"type": "content_block_delta", "index": 1, "replayed": false, "delta": {"type": "text_delta", "text": "An ind"}}

event: content_block_stop
data: {"type": "content_block_stop", "index": 1, "incomplete": true}

event: message_delta
data: {"type": "message_delta", "delta": {"stop_reason": "max_tokens", "stop_sequence": null, "stop_details": {"type": "max_tokens", "resumption": {"type": "available", "token": "Er0BCkYIBxgC..."}}}, "usage": {"output_tokens": 32768}}

event: message_stop
data: {"type": "message_stop"}
```

Block 1 closes with `"incomplete": true`, so it does not belong in `content`. The token for resuming arrives one event later, inside `message_delta`, and `message_stop` ends the stream.

The resuming request then streams the following:

```sse
event: content_block_start
data: {"type": "content_block_start", "index": 0, "content_block": {"type": "text", "text": ""}}

event: content_block_delta
data: {"type": "content_block_delta", "index": 0, "replayed": true, "delta": {"type": "text_delta", "text": "An ind"}}

event: content_block_delta
data: {"type": "content_block_delta", "index": 0, "replayed": false, "delta": {"type": "text_delta", "text": "ex speeds up"}}
```

The interrupted block restarts from its beginning. "An ind" comes marked `"replayed": true` because the paused response had returned it, and "ex speeds up" is marked `false` because it is new.

The block was number 1 before the pause and is number 0 now, since indexes restart at 0 in every response. Blocks are therefore assembled per response. The stored text uses both deltas and reads "An index speeds up". The screen, which already shows "An ind", skips the replayed delta and adds only "ex speeds up".